A support lead at a small software company keeps the help center on GitBook and wants Claude to handle more of the upkeep: setting up sites, editing pages, and keeping the API reference tidy. She wonders whether one install covers that range.

The Claude Marketplace lists a plugin called GitBook, at claude.com/marketplace/plugins/gitbook. Its listing calls it a "comprehensive skill for GitBook documentation" that can "create, manage, and author GitBook sites end-to-end." According to the listing, the plugin works through three routes: the GitBook MCP, the REST API and Git Sync. It also covers OpenAPI reference docs and integrations, so the API pages she has in mind fall within its stated scope. To install it, she opens the listing and uses the Add to Claude button, which opens in a new tab.